**My `.zshrc` seemed to run even though I denied Claude's first Bash command. Is that a bug in Claude Code?**

It is most likely intended. Claude Code 2.1.327 (November 17, 2026) made a session's first Bash command faster by allowing shell start-up files to run before that command is approved. The side effect is what you saw: those files may run even when you go on to refuse the command. If you would prefer that they not run early, turn the head start off with an environment variable before launching Claude Code:

```bash
export CLAUDE_CODE_DISABLE_SHELL_HEAD_START=1
claude
```

Doing so gives up the speed gain on the first command. Run `claude --version` to check whether your installed version includes this change.